A platform engineer at a furniture retailer has been told that all AI traffic must run through the cloud account the company already pays for, and she worries that the back-office assistant will need rewriting. It will not. The code in Anthropic's commerce-agents repository (Claude Commerce Agents) calls the Anthropic API by default, and each runtime path has one place where a deployment points it at GCP Vertex AI, AWS Bedrock, Microsoft Foundry, or an in-house gateway instead. The deployment guide, `docs/deployment.md`, covers both the shopping agent and the merchant agent, though its examples use the shopping names. For the merchant role, which her staff use, she reads each example with `MerchantAgent`, `merchant_agent_sdk`, and `merchant-agent/managed-agents/` swapped in one for one. Not every path reaches every platform, so she checks the guide's support matrix for her path.